Museum visitors scan a code beside an exhibit and ask questions. "When was this painted?" needs a fast reply, while "compare these two techniques" deserves care. The developer works on Microsoft Foundry (hosted on Anthropic) and wants a Sonnet or Haiku model that adjusts to both kinds of question.

Adaptive thinking does this: a factual question can get no thinking block at all, and a multistep one gets a long block. Through the Messages API on Microsoft Foundry (hosted on Anthropic), and equally on Claude Models on Google Cloud (Google managed), it is supported on Claude Sonnet 5.6, Claude Sonnet 5.5, Claude Sonnet 5, Claude Sonnet 4.6, and Claude Haiku 5.5. Set `thinking` to `{"type": "adaptive"}`.

If Claude Sonnet 5.5 or Claude Haiku 5.5 thinks too much, lower effort, because a prompt doesn't reliably reduce thinking on those models.